Claude for Government billing, as Anthropic described it on July 7, 2026, lets program offices tie AI spend to appropriated funds. An office has two options: it can use standard seats, or it can define its own seat tiers, each carrying spend and model limits. Usage is purchased in fixed increments and is subject to a hard not-to-exceed cap.